Someone can reply to a quiet Slack thread, and Claude continues from the point where the work stopped, provided the session is still kept. Claude Tag describes a thread as durable for this reason. The continuity has a consequence worth knowing: removing a message or the whole thread in Slack leaves Anthropic's copy in place. That copy, which contains everything Claude read and said in the thread, is the session's transcript, and it is stored on Anthropic's side.